Three user actions in the Deal Desk workshop app each correspond to an event type in the Claude Managed Agents API. Confirming a gated tool call is a `user.tool_confirmation` event, defining an outcome is a `user.define_outcome` event, and writing a chat message is a `user.message` event. All three are delivered to the session through the same method, `sessions.events.send`.